An engineer building a code assistant on the Claude API could paste an entire repository into the prompt or include only the files related to the bug. Having room for the whole repository doesn't make it the better choice, because accuracy and recall decline as the number of tokens climbs. Curating the context deserves the same attention as its size. The decline itself is known as context rot.